**What does a safe replace function look like in Python?**

*I've used `str.replace` forever, but what should wrap it when Claude's text editor tool sends a `str_replace` command?*

Count the occurrences first and write only when there is exactly one. Here is a Python implementation for the text editor tool (`str_replace_based_edit_tool`):

```python
def safe_replace(file_path, old_text, new_text):
    """Replace text only if there's exactly one match."""
    with open(file_path, "r", encoding="utf-8") as f:
        content = f.read()

    count = content.count(old_text)
    if count == 0:
        return "Error: No match found"
    elif count > 1:
        return f"Error: Found {count} matches"
    else:
        new_content = content.replace(old_text, new_text)
        # Write ? for invalid Unicode, since an error here would leave the file empty
        with open(file_path, "w", encoding="utf-8", errors="replace") as f:
            f.write(new_content)
        return "Successfully replaced text"
```

The file is read as UTF-8. A count of 0 yields the no-match error, and a count above 1 reports how many were found. Both leave the file untouched. A single match is replaced and returns "Successfully replaced text".